Someone who works in Claude Code and wants ToolUniverse's scientific tools has a dedicated set of instructions, distinct from the "Browse extensions" and "Install" clicks used in the Claude Desktop App. Those instructions are the ToolUniverse guide for Claude Code. A reader who needs to know how the integration works technically, or wants more detail on accessing it, should turn to the MCP Server Documentation published by ToolUniverse.